**Where ELA prerequisite and forward standards come from**

A differentiated ELA teacher plan made with the Learning Commons Knowledge Graph connected includes the footer "Standard text retrieved from the Learning Commons KG. Prerequisite and forward standard grounding reflects CCSS [strand] vertical alignment." The note reflects how those two standards are chosen: Claude draws on how the strand aligns vertically across grades, for instance using the previous grade's and following grade's parallel standards. The graph cannot supply them, since `find_standards_progression_from_standard` yields nothing for ELA. For that reason `k12-lesson-differentiation`, a skill in anthropics/k12-teacher-skills, rules out calling that tool for this subject.